Amara's home-made benchmark opens thirty clients against her MCP server and times everything together. The slowest samples always come from the first moments, and she can't tell whether connecting or the tool itself is slow.

The MCP Inspector keeps the two apart. In a CLI load run with `--load-connections <n>`, available for HTTP and SSE servers, every connection opens before the clock starts. Setup is therefore excluded from call latency, and the connect times are reported separately in `connections.connectMs`:

```bash
mcp-inspector --cli https://example.com/mcp --method tools/call --tool-name search \
  --tool-arg query=mcp --load --load-concurrency 30 --load-duration 30 \
  --load-connections 30
```

In the summary, Amara reads the call latency to judge the `search` tool. For the cost of opening a session she reads `connections.connectMs`, which holds `min`, `mean`, `max` and percentiles such as `p50` and `p99`.